**`archived_at` on a project tag value**

`archived_at` shows whether a value on a project tag key's list is archived: it holds a timestamp for an archived value and `null` otherwise. The field appears in responses from the beta Admin API for Claude Enterprise project tags. It matters before a removal. When a claude.ai project's tag uses an archived value or an archived tag key, taking the tag off is final, because it can't be set on the project again.